An investor's analyst reviewing support software vendors wants hard numbers: does the company use its own product, are customers adopting it, and at what volume? Anthropic's customer story about Tidio gives three figures for Lyro, Tidio's Claude-powered AI agent for customer service. First, Tidio automated 71% of its own customer support across live chat and email. Second, adoption of Lyro grew by 700% in just one year. Third, Tidio resolved over 2 million customer conversations through AI automation. The analyst should note that the 71% figure describes Tidio's internal support operation rather than its customers' results, and that all three numbers are results reported in Anthropic's story about Tidio's work with Claude.